Amara teaches an evening coding workshop and learns best from files that already work. For next week's session on Claude Code plugins, she wants ready-made configurations to show rather than starting from a blank page.

The mcp-integration skill of the plugin-dev plugin (anthropics/claude-plugins-official) ships three working example configurations for Model Context Protocol (MCP) servers, which give a plugin tool access to external services. They sit in the skill's `examples/` directory:

- `stdio-server.json` configures a local stdio MCP server, the type that runs as a child process.
- `sse-server.json` configures a hosted SSE (Server-Sent Events) server with OAuth.
- `http-server.json` configures a REST API with token auth.

The skill describes four server types in total, and the listed examples cover three of them: stdio, SSE and HTTP. None of the three listed files is for the fourth type, ws (WebSocket).